For a florist's delivery router, Claude calls a geocoding tool with a short street address and receives a bulky block of map data. The developer wants the map data dropped later on, but wants the addresses to remain visible as a record of what was looked up.

The default behavior of tool result clearing does this. The `clear_tool_uses_20250919` strategy, part of context editing on the Claude API (beta header `context-management-2025-06-27`), clears only tool results unless told otherwise. Each cleared result is replaced with placeholder text indicating to Claude that it was removed. The tool calls, meaning the tool use parameters such as the address, stay in place.

An agent with the opposite shape, sending large payloads into its tools, can set `clear_tool_inputs` to `true`. The API then clears both the tool results and the tool calls. The florist's router leaves that option unset.